**Q: I assumed automated grading means my RAG answers have to match the reference text almost word for word. Is that how the Claude Cookbook RAG eval works?**

No. In the end-to-end evaluation of the July 2024 Claude Cookbook "Retrieval augmented generation" guide, an LLM judge (Claude 3.5 Sonnet in the recorded run) graded on substance. It passed an answer that said "Claude Console" where the reference said "Developer Console", calling that a minor difference in terminology. It passed another that gave the right date and features but left out the names of specific tabs. Extra material was also accepted, including code examples and additional details, as long as nothing contradicted the reference answer. The answers being graded came from Claude 3 Haiku.